**Exit status `3` before and after the first successful `axt-verify` run**

Exit status `3` means `axt-verify` could not complete its check of the Access Transparency transparency log (beta), and its significance depends on timing. For a newly enabled organization, status `3` together with `404` responses is expected. Anthropic creates the log when it records the first Access Transparency event, and every transparency log endpoint returns `404` until then. After any run has succeeded, that explanation no longer applies, so a status `3` that persists should be escalated.